`waypoints/01_clinical_research_summary.json` is the file in which Anthropic's clinical-trial-protocol skill records the findings of its research step. The skill, part of the healthcare plugin in the anthropics/healthcare GitHub repository, has a waypoint-based architecture, and this waypoint file is expected to be about 10-15KB. The same step also updates `waypoints/intervention_metadata.json`, adding regulatory information to the file that it read at the start for the intervention's name, type and indication.